**Q:** Moving from bedrock-runtime to Microsoft Foundry next quarter. Adaptive thinking still stable there? And what's its data retention status?

**A:** It is stable on both, so the move doesn't change the feature's status. Adaptive thinking, in which Claude chooses for each request whether and how long to think, is stable on every one of these platforms:

- Claude API
- Amazon Bedrock, including bedrock-runtime
- Claude Platform on AWS
- Claude Models on Google Cloud, in both the Anthropic managed and the Google managed form
- Microsoft Foundry

On retention, adaptive thinking is eligible for zero data retention (ZDR). That eligibility has an exception: restrictions apply to Covered Models, so check whether the model you call is one of them before you count on ZDR.